**Responding to `linked_organization_spend_limit_reached`**

`linked_organization_spend_limit_reached` tells an app that a request billed to a customer through Linked billing (Claude Platform, beta) was refused, but it doesn't give the reason. The app also has no view of the customer's cap or how much of it is used. The remedy is to ask the customer to check three things:

- their spend cap for the app
- their organization's **Monthly spend limit**
- their credit, since a lack of credit that can pay causes the same error